**Q: legal-builder-hub `/disable`: any record kept? Where?**

Each disable action is logged. The `/disable` command, which belongs to the legal-builder-hub plugin in Anthropic's claude-for-legal repository and switches off a community skill without removing its files, writes the action to the hub's install log:

```
~/.claude/plugins/config/claude-for-legal/legal-builder-hub/install-log.yaml
```

That file, `install-log.yaml`, sits in the plugin's config directory alongside the hub's `CLAUDE.md` configuration. The install log also feeds one of the command's safety rules: the `disable` skill tells Claude to consult it, together with the installed table in `CLAUDE.md`, to check that the named skill was installed through the hub.